You want the MCP tools you have named to be evaluated by the server, and any unnamed newcomer to stop for approval. On Claude Managed Agents (beta), list each known tool in the toolset's `configs` with `auto`, whether it reads or changes data, reserving `always_ask` for one whose changes outside the sandbox can't be reversed. The same two values fit custom tools, where `always_ask` also applies if relayed end-user text alone should not trigger them. Newcomers and tools without a policy are caught by `always_ask` in the toolset's `default_config` (`defaultConfig` in Java and PHP, `DefaultConfig` in C# and Go).